**What's the recommended way to get our company's plugins onto everyone's Claude Desktop on 3P?**

Set up a plugin marketplace. That is a catalog file named `marketplace.json` that lists Claude plugins, and it's the recommended way to distribute an organization's plugins in Claude Desktop on 3P. As the administrator you have two jobs. First, host the marketplace, either in a git repository or over HTTPS. Second, add the marketplace to your Claude Desktop configuration. After that, Claude Desktop keeps each device in sync with the catalog. The sync covers both the Claude tab and the Code tab, so people working in either one get the plugins from the same marketplace.